A Claude Enterprise member who holds a usage-based seat can check how much they have used Claude without asking an admin. They see their own numbers only, never a colleague's. The place to look is Settings > Usage, available in Claude Desktop and in Claude on the web. People who are seat-based users, or whose organization has FERPA or HIPAA protections, will find a different page under that name.